A team lead named Tomás keeps a shared text file of Claude Code prompts that worked for his colleagues. People paste them in, but when a task doesn't match anything in the file, nobody knows how to write a new one that works as well.

The Claude Code prompt library covers the missing part. Its copy-paste prompts are collected from various Anthropic guides, including Common workflows, Best practices, and How Anthropic teams use Claude Code. Each one comes with an explanation: select a prompt's title and read **Why this works** to see the pattern behind it.

Tomás asks his team to open an entry close to their task, such as "Follow an existing pattern" or "Optimize against a measurable target", and read **Why this works**. They then write a prompt of their own on the same pattern, since the entries are intended as starting points rather than scripts.